**Q: Do I need to learn some query syntax to use Omega Point through Claude? And will the numbers match what my team sees on the platform itself?**

Plain language is how you ask. Omega Point says that users of its Claude connector put questions in ordinary words and that Claude returns "deterministic answers that tie out to the platform." To tie out means to reconcile, so the claim is that the answers agree with the Omega Point platform's own figures. This is Omega Point's description of its connector, which runs the same risk and performance analytics that sit behind the company's institutional dashboards for hedge funds, asset managers and allocators.